Ben, a platform engineer, opens his notebook by announcing the agent he is about to construct and the components it will use. A teammate reads it and says she still doesn't know why she should care.

The cookbook-audit skill in the anthropics/claude-cookbooks repository, which audits Anthropic Cookbook notebooks, tells introductions to avoid leading with machinery. Its example of what to avoid is "We will build a research agent..." It tells them instead to lead with the problem or value, and its example of that is "Your team spends hours triaging CI failures..." This follows the skill's principle of problem-first framing, which puts the problem being solved and the value delivered ahead of the thing being built.

Ben rewrites his first sentence to describe the trouble his readers face, and the agent appears later as the means of fixing it.